Zoom's Postman collection is offered for interactive exploration of the Zoom API, as noted in the OpenAPI reference of the partner-built Zoom plugin for Claude (anthropics/knowledge-work-plugins). Importing it takes three steps: open Postman, click Import, and enter the URL https://www.postman.com/zoom-developer/zoom-developer-api. The reference also links to the collection at https://marketplace.zoom.us/docs/api-reference/postman.